**The Home tab setting for personal connectors**

The **Home** tab of the Claude app in Slack is where a Claude Tag user changes their saved answer about personal connectors, the tools on their own claude.ai account. It offers three options: **Auto mode**, **Ask every time** and **Allow with review**. Until the user saves a choice, the setting is **Ask every time**.